**We're choosing a language for a new Claude service that will manage its own MCP connections. Do all the Anthropic SDKs support that equally? Rust is on the shortlist.**

Rust is the exception. Client-side MCP helpers, the functions that convert Model Context Protocol (MCP) tools, prompts and resources into Claude API types, ship for seven Anthropic SDK languages: Python, TypeScript, C#, Go, Java, PHP and Ruby. The Rust SDK has none. A Rust application can still give Claude the tools of a remote MCP server by setting the `mcp_servers` API parameter, which belongs to the MCP connector (beta) and suits servers reachable by URL when only tools are needed. If you want the helpers for local servers, prompts or resources, choose one of the other seven.